**tres-tx-story: arrow label placement**

The tres-tx-story skill of the TRES Finance plugin for Claude Code gives Claude label placement rules for its transaction flow diagram and allows "no exceptions". Each label goes at the arrow's horizontal midpoint and 12px above the arrow, where `arrow_y` is the arrow's vertical position. Claude must never put two labels at the same y coordinate, and must never use `text-anchor="start"` for labels that fall near node edges.

```
Label x = midpoint_x of arrow (191 for outflows, 457 for inflows)
Label y = arrow_y - 12
text-anchor = "middle"
font-size = 10.5px
font-weight = 500
```